`bond_price` is the LSEG tool used in the pricing step, step 2, of the `/analyze-bond-rv` command in the LSEG Financial Analytics Plugin. The command tells Claude to call it with the bond identifier or identifiers that the user supplied. From the result Claude extracts the clean/dirty price, yield, duration, convexity, DV01 and currency. When the user has provided a benchmark bond for comparison, that bond is priced too.